Resending a saved Claude Messages API conversation that uses async tools can return the `unexpected tool_use_id` error if a tool error ended the loop earlier. In Anthropic's async tool loop tutorial program, such an exit drops Claude's response and the late results, meaning results of background calls, that were about to go out. The calls that own those results remain `running` in the history. To prevent this, catch the error when a quick tool breaks or a slow tool fails to launch, keep the loop alive, and answer that call with a `tool_result` carrying `"status": "failed"`.